The Morning Consult survey commissioned by Zoom included a finding about AI at work: among leaders whose teams use AI, 84% reported faster task completion and increased productivity. According to Anthropic's case study, Zoom had identified a need to streamline workflows so that users could concentrate on tasks requiring human creativity and strategic thinking, and it saw generative AI as a potential solution.